One string has to appear in two places when a Claude Managed Agents (beta) agent uses an MCP server: in the server's declaration and in the `mcp_toolset` entry for its tools.

```python
server = {"type": "url", "name": "github", "url": "https://mcp.example.com/github"}
toolset = {"type": "mcp_toolset", "mcp_server_name": "github"}
```

In this Python pair the string is `github`. The declaration goes in `mcp_servers` (Go `MCPServers`, C# `McpServers`, Java and PHP `mcpServers`) and carries it as `name` (`Name` in Go and C#). The toolset field that must equal it is `mcp_server_name` (Go `MCPServerName`, C# `McpServerName`, Java and PHP `mcpServerName`).